**`taskBudget` option and `EffortLevel` type**

`taskBudget` was added in version 0.2.84 of the Claude Agent SDK for TypeScript. The option provides API-side token budget awareness, allowing the model to pace its tool use within a token limit. Version 0.2.84 also exported the `EffortLevel` type so that consumers could reference effort values directly. At that release its members were:

```ts
'low' | 'medium' | 'high' | 'max'
```